**An interruption by a different model is temporary**

Two events put a different model in the middle of a Claude conversation: a refusal that triggers a fallback, and a router that calls another provider. Neither one destroys earlier reasoning. The fallback model works without the refusing model's thinking, which it can't read, and the model you originally asked for later reads its own thinking plus the fallback's. For the outside provider, append the turn last, using `text` and `tool_use` content. Preserved thinking, on models such as Claude Opus 5.6, keeps Claude's prior thinking blocks valid.